**What can kill a customer's Claude billing tokens before they expire?**

*An access token for one of our Claude Platform OAuth connections died with time left on it. What should I check?*

In the Claude Platform OAuth beta, several events revoke a `billing:attribution` connection's tokens, and the current access token goes with them. Check whether:

- The customer unlinked, or your app did.
- Someone archived the workspace in which the tokens run.
- Your app revoked one of that connection's tokens at `https://auth.claude.com/v1/oauth/revoke`.
- The customer approved a fresh authorization request with different scopes for the same user profile, and your app exchanged its code. That new connection supersedes the earlier one.
- A refresh token already replaced by a refresh was sent again more than 30 seconds later.